**I've been assuming that `joinMeeting` in the Zoom Meeting SDK React Native wrapper gives me back some kind of meeting object on Android. Is that right?**

No. The native bridge notes in the Zoom plugin, a partner-built Claude plugin for planning, building and debugging Zoom integrations, say that `joinMeeting` and `startMeeting` on the Android bridge both resolve numeric result codes. The bridge is the native layer that carries out calls made from React Native, so what your app receives from either Android call is a number. The notes describe the wrapper as currently behaving like a command-based API, and they advise building app-level state handling around command results such as these codes, along with native UI transitions.